Two things are worth knowing on the day you swap Claude Compliance API keys. First, a new Console Admin API key may end up with more access than the one it replaces: creating it while the Safety Cases API is available adds the Safety Cases scopes. Second, the integration can resume paged results from its saved position using the new key. That works because pagination cursors belong to the organization and are not tied to the key that obtained them.